# Worked example: stubbing a turn in a Claude Code mod test

Suppose a Claude Code mod has hooks on turn, prompt and tool events and passes each one on with `next(e)`. No model or tool runs under `claude plugin test`, so stubs registered with `on` supply Claude Code's answers. A stub for an event returns that event's own result.

```typescript
import { expect, test } from 'claude-code/testing'

test('a turn passes through', async ($, on) => {
  on('turn.start', ($, e) => ({ turnId: e.turnId }))
  on('prompt.submit', ($, e) => ({ text: e.text }))
  on('prompt.fill', () => ({ isFilled: true }))
  on('turn.complete', () => ({ text: '' }))
  on('tool.call', () => ({ result: 'ok' }))
  on('turn.step', async function* ($, e) {
    yield { kind: 'text', index: 0, text: 'ok' }
    return { turnId: e.turnId, index: e.index, answer: 'ok', toolUses: [], stopReason: 'end_turn', usage: null }
  })

  const stream = $.turn.step({ turnId: 't', index: 0, model: 'claude-test', messageCount: 1 })
  let step = await stream.next()
  while (step.done !== true) step = await stream.next()
  const result = step.value
  expect(result.answer).toBe('ok')

  await $.tool.call({ tool: 'Bash', command: 'ls' })
  await $.turn.complete({ turnId: 't', reason: 'answer', answer: 'ok', durationMs: 0, isAborted: false })
})
```

Four of the stubs are one-liners: `turn.start` echoes the turn ID, `prompt.submit` echoes the text, `prompt.fill` reports `isFilled`, and `turn.complete` returns empty text.

The `turn.step` stub differs because it is an async generator. Each `yield` stands for one piece of the model's streamed reply, and the returned object is the result of the whole request. The test reaches that object by calling `stream.next()` until `done` is `true`. The `result` is what the stub returned after the mod's `turn.step` hook has had its chance to change it, so `result.answer` is `'ok'` for a hook that leaves it alone.

The tool call carries the tool's name and its arguments as fields of one object, and the `tool.call` stub answers with `{ result }`.